Partway through a conversation, a person on the hotline asks where the closest safe place to stay is, and the support specialist has to leave the chat to find out. William Bondurant, CTO of RAINN, which runs the National Sexual Assault Hotline, described this gap to Anthropic. At the time of the interview, specialists had to switch over to the information database RAINN maintains internally, look up the answer, and come back to the conversation. That applied to questions such as the statute of limitations in a given state and to local resources. The search sidebar he wants to build next, modeled on the Claude plugin for Excel, Word or PowerPoint, is meant to surface those answers directly, such as the address of the nearest shelter in a given city, so that "the survivor doesn't wait."